**`/v1/tunnels` for new MCP tunnel integrations**

`/v1/tunnels` on the Claude API is the endpoint that new MCP tunnel integrations should use. Requests to it send this beta header:

```
anthropic-beta: mcp-tunnels-2026-06-22
```

They authenticate with a WIF token that carries the `workspace:manage_tunnels` scope. The endpoint supersedes the deprecated Admin API route `/v1/organizations/tunnels/{tunnel_id}/rotate_token`, which will be removed after a migration window.